**Self-test: planning an eval for a comment moderator**

A community site uses the Claude API to mark comments as "off-topic" or "on-topic". The app may call a tool to fetch the parent thread. The eval's cases are labeled, with off-topic comments as positives and on-topic comments as negatives. Answer each question before reading on.

**1. What determines the grading method?**
The shape of the output does. The question is whether the output space is constrained or open-ended. This app returns a label from a closed set, which is constrained, so a programmatic comparison with the expected label can produce the pass/fail. If the app wrote free-form explanations to commenters instead, that output would be open-ended and would need a judge.

**2. How many numbers should summarize the results?**
Five, since this is classification: overall accuracy, precision, recall, specificity and false-positive rate, each reported separately. A lone pass-rate is not enough.

**3. Which cases does each metric describe?**
Report precision and recall on the positives. Recall says what fraction of off-topic comments were caught, and precision says what fraction of flagged comments were truly off-topic. Report specificity on the negatives, as the fraction of on-topic comments left alone. The false-positive rate is the fraction of on-topic comments flagged by mistake.

**4. A moderator asks how often the app fetches the thread and how slow that makes it. Can the eval show this?**
Yes. Besides output quality, the runner can record side-channel metrics for every case. Tool-call count and latency answer the moderator's question. Cost and output length, counted in words or tokens, are also available. The app's owner picks the ones that matter for the product.